After reading up on a promising website visitor, Lukas, a regional sales manager, decides that it is worth pursuing. He wants the company labelled and filed where his team keeps its targets, and he would prefer to stay in his chat with Claude.

The `add-to-pipeline` skill in the Leadfeeder plugin for Claude tags a company, adds it to a list in Leadfeeder, or does both. It is intended for the moment when a user wants to action a company. The plugin's listing gives example requests:

```
tag Acme as Hot Lead
add Acme to my DACH-Enterprise list
mark Acme as Tier-1
```

Lukas types a request of that kind, and Claude picks the skill. It handles the "saved account" end of the work that the plugin's six skills cover.